**Q: I assume the `@` file reference in a Claude Code slash command only works with a hard-coded path. So I can't let the user pick the file, right?**

That assumption is mistaken. The `@` syntax, which includes a file's contents in the prompt, can be combined with a positional argument as `@$1`, so the command includes whatever file path the user passes in. The plugin-dev toolkit's command-development skill from Anthropic demonstrates it with a documentation command:

```markdown
---
description: Document file
argument-hint: [file-path]
---

Generate documentation for @$1
```

Here `$1` is the first argument, `argument-hint: [file-path]` documents that a path is expected, and the leading `@` turns that path into a file reference.